**Ten rows to review before contacts reach TRES**

A user importing contacts into TRES Finance gets a chance to check the data before the import goes ahead. Ten rows, the first ones due for import, are laid out in a table showing address, name and tags. Alongside them come counts of all rows in the file, rows dropped because the name was blank, and rows that remain, plus any duplicates. The user's confirmation is then requested. This checkpoint is an instruction to Claude in tres-import-contacts, a skill of the TRES Finance plugin for Claude Code.